Halfway through a session, an agent built on the Claude API might need a new instruction, a different tool, or a note that applies only briefly. Editing `system` or `tools` directly would lose the cached prefix. Most such edits can be appended instead, on models that offer the form. New instructions go in a mid-conversation `role: "system"` message within `messages`, tool changes go in `tool_addition` or `tool_removal` blocks, and short-lived text goes in a turn-scoped reminder with `clear_at`.